**My computer-use agent mostly clicks and types, but one bad plan sinks the run. What can Claude Platform do about that?**

*Ninety percent of the steps are routine. I hate paying for a top model just to get the strategy right.*

The advisor tool, currently in beta, was made for that shape of work. It splits the job between two models. A faster, lower-cost model, called the executor, carries out the task. In the middle of generation, the executor can consult a higher-intelligence model, called the advisor, which reads the conversation and returns a plan or a course correction. The executor then continues with the task.

Computer use is one of the long-horizon agentic workloads that the pattern fits, along with coding agents and multistep research pipelines. What they share is that most turns are mechanical while an excellent plan is crucial.